A research associate is setting up a spreadsheet to compare a company against its listed rivals and needs to know which columns to collect. The equity research initiation report template in Anthropic's initiating-coverage skill (equity-research plugin, anthropics/financial-services repository) fixes them for its comparable companies table:

```
Company         Ticker   Market   EV/Rev   EV/Rev   EV/EBITDA  EV/EBITDA  Rev     EBITDA
                         Cap($B)  2024E    2025E    2024E      2025E      Growth  Margin
Peer A          PERA     XX.X     X.Xx     X.Xx     XX.X       XX.X       XX%     XX%
[Company]       COMP     XX.X     X.Xx     X.Xx     XX.X       XX.X       XX%     XX%
```

He needs each company's name and ticker, its market cap in billions of dollars, two multiples of enterprise value (EV to revenue and EV to EBITDA) for two estimate years each, revenue growth and EBITDA margin. The template shows 2024E and 2025E as those years. Row order is set too: the peers come first, Peer A through Peer D in the template, and the covered company takes the last row.